**First time touching OCSF. Before I copy over user details, is there any setup needed for the `actor` on a Compliance API Security posture activity?**

Two things. First, add `host` to `metadata.profiles`. In the Open Cybersecurity Schema Framework (OCSF), a profile is an optional set of attributes, and `host` is the profile that carries `actor`. Second, copy the activity's `actor.type` unchanged to `unmapped.actor.type`, so the stored event still records the kind of actor, such as `user_actor` or `system_actor`. The mapping is written for OCSF 1.6.0. For an activity performed by a user, those two parts look like this:

```json
{
  "metadata": { "profiles": ["host"] },
  "unmapped": { "actor": { "type": "user_actor" } }
}
```